**An early streamed refusal that some Claude SDKs retry and others return**

Suppose that a Claude stream is refused before it has produced anything, and the refusal carries no fallback credit token. A TypeScript, C#, Java, or Ruby application receives that refusal and has to deal with it, while a Python, Go, or PHP application gets a retry on a fallback model. The difference lies in each SDK's version of the beta client-side refusal fallback middleware, for example `BetaRefusalFallbackInterceptor` in Java and `RefusalFallbackMiddleware` in PHP.